An instructional technology coach is preparing a staff workshop, and a math teacher has asked her exactly which actions a classroom add-on for Claude makes available. She wants to put the precise names on a slide.

The add-on is the Brisk Teaching connector, and its page in the Claude marketplace on claude.com lists nine tools. Three names begin with "create": `create_teaching_resource`, `create_boost_activity` and `create_batch_feedback_assignment`. Three begin with "get": `get_boost_activity`, `get_teacher_context` and `get_teaching_resource`. The remaining three are `generate_next_ideas`, `list_standards` and `finalize_boost_activity`.

She can also sort the slide by what the names refer to. Three tools mention a boost activity (create, get and finalize), and two mention a teaching resource (create and get). The other four names each refer to a different thing: next ideas, a batch feedback assignment, standards and teacher context.